# How to get a Claude apps gateway through its first boot in development

1. **Run the native binary.** Under Node, the gateway exits with `requires the native binary`. Install Claude Code with one of the standalone install methods to get past it.

2. **Start a database.** The gateway can't boot without Postgres, and for local development a disposable container will do:

   ```bash
   docker run --rm -p 127.0.0.1:5432:5432 -e POSTGRES_HOST_AUTH_METHOD=trust postgres
   ```

3. **Point the gateway at it.** Set `store.postgres_url` in `gateway.yaml`, the file the gateway reads at boot. Skipping this step gives a config validation error naming that key.

4. **Keep the URL parseable.** List exactly one host. Against a database that uses a password, put the password in `store.password`, because an unencoded `/`, `?`, `#`, or `%` in a password inside the URL breaks parsing. The resulting exit message is `store.postgres_url in <path> is not a URL the gateway can read` on v2.1.290 and later, and a bare `Invalid URL` or `URI error` on earlier versions.

5. **Check the identity provider (IdP).** The gateway signs developers in through OpenID Connect (OIDC), and `oidc.issuer` identifies the provider. Verify that the issuer is reachable from where the gateway runs, such as its pod, and that it serves `/.well-known/openid-configuration`. If boot stops with an OIDC discovery error after `config.load`, either the issuer can't be reached or the gateway doesn't trust its TLS chain. Setting `ca_cert_pem` under `oidc` handles an issuer on private PKI.